A developer of an invoice-processing pipeline launches a container for each claimed job with `ant beta:worker poll --on-work`. She has written glue code that reads several environment variables and hands each one to the Python worker.

That glue is unnecessary. In Claude Managed Agents self-hosted sandboxes, `EnvironmentWorker.handle_item()` services one already-claimed work item, and it has a fallback for each value it isn't given:

- The IDs come from `ANTHROPIC_WORK_ID`, `ANTHROPIC_ENVIRONMENT_ID` and `ANTHROPIC_SESSION_ID`.
- The key comes first from the worker's own `environment_key`, then from `ANTHROPIC_ENVIRONMENT_KEY`.
- The per-session secret comes from `ANTHROPIC_WORK_SECRET`.

Because of these fallbacks, inside an `ant beta:worker poll --on-work` container she can call `handle_item()` with no arguments. The order for the key matters: an `environment_key` set on the worker is used ahead of the environment variable.